Release manager Aisha has pasted the same deploy checklist into three package folders so that Claude can find it wherever a developer starts working. The copies have already diverged, and a fourth package has none.

One copy is enough if she makes it a Claude Code skill at the top of the repository. Skills are instructions that Claude loads on demand from `.claude/skills/` folders, and those that many directories share, such as a deploy checklist or PR conventions, belong in the repository root's `.claude/skills/`. A session started in a subdirectory picks up skills from every parent up to the root, and a session started at the root has the root skills, so the checklist loads from any starting directory.

```bash
mkdir -p .claude/skills/deploy-checklist
```

She writes `SKILL.md` inside that folder and commits it. If the checklist must also work in other repositories, a plugin is the better home.